# Pairing session: why a Managed Agents research agent cannot fetch a page

Two engineers are looking at a Claude Managed Agents cloud environment (beta, header `managed-agents-2026-04-01`) whose Python `config` contains:

```python
"networking": {
    "type": "limited",
    "allowed_hosts": ["api.example.com"],
}
```

**Mara:** `web_fetch` keeps handing the agent an error result for `docs.example.com`. That tool runs on Anthropic's servers, so why would a sandbox setting matter?

**Theo:** In `limited` mode, `allowed_hosts` covers `web_fetch` and `web_search` as well as the sandbox. A fetch to a host outside the list returns an error result. Search is quieter, because it drops results from hosts that don't match.

**Mara:** Would `allow_mcp_servers` or `allow_package_managers` help?

**Theo:** Neither adds a host for those two tools. We have to list `docs.example.com`, and once we do, the sandbox can reach it too.

**Mara:** Suppose we emptied the list.

**Theo:** Then no call to either tool returns a page or a result.

**Mara:** Our other agent runs in a self-hosted sandbox on our own infrastructure, the alternative to `type: cloud`. It searches freely.

**Theo:** That is expected. Self-hosted environments don't limit these tools, and neither does `unrestricted` networking.

**Mara:** How do we restrict the tools further?

**Theo:** On the agent. The tool's entry in the agent toolset accepts `allowed_domains` or `blocked_domains`.